Keeping a Zoom bot's video off takes no action call on the video controller in the advanced bot example from the partner-built Zoom plugin's Windows Meeting SDK guide. The bot gets its `IMeetingVideoController` from `meetingService->GetMeetingVideoController()` and does one thing with it, which is to register an event listener:

```cpp
videoCtrl->SetEvent(new VideoEventListener());
```

The off state comes from how the bot joins. A comment in the example explains that video is off by default when the meeting is joined with `isVideoOff = true`.